When a member of a Claude Enterprise organization signs in through single sign-on, the audit log writes `user_signed_in_sso` with the SSO `domain`. Signing in via Google produces `user_signed_in_google`, and signing in via Apple produces `user_signed_in_apple`, each with the `email_address` that was used. Leaving the account is logged as `user_signed_out`. If someone edits the name on their account, the previous value appears as `old_name` and the replacement as `new_name` in a `user_name_changed` event.